Rosa administers an agent platform and wants to approve remote MCP servers by reading a static list of their tools once, then granting access on that basis. She opens a server's published description and finds no tools in it.

The gap is deliberate. MCP Server Cards, the public documents that describe a remote Model Context Protocol server, exclude primitive definitions: tools, resources and prompts. SEP-2127 (created 2026-01-21, now Final) treats this exclusion as a safety property, because it means clients cannot trust a static manifest for access-control or safety decisions. What a server exposes can vary by authenticated user, session, configuration or feature flags.

Rosa can use the card to learn where and how to connect. Primitives are always validated at runtime through the standard list operations, `tools/list`, `resources/list` and `prompts/list`, with the logged-in user's identity.